**Q: BigQuery interactive vs batch priority: what's the trade-off?**

The difference concerns concurrency and waiting. A BigQuery query job's `priority` field, set inside `configuration.query` when submitting with `jobs.insert`, takes one of two values. `INTERACTIVE` is the default, and a query at that priority counts against the concurrent-query limit. `BATCH` queries are queued and have no concurrency limit, but they may wait before running. This is how the bigquery-api skill in Anthropic's claude-tag-plugins repository describes the two settings. If you leave `priority` out, the job runs as `INTERACTIVE`.